**Q: Chrome extension won't connect to Claude Code, and the switch for it in the desktop app is inactive. Which piece do I restart?**

Start with the extension. Whether Claude in Chrome is failing to connect to Claude Code or to Claude Desktop, the first step is to restart or update the Chrome extension itself.

After that, the fix depends on the symptom, and you have both:

- **Claude Code:** if the extension still won't connect, restart or update Claude Code.
- **Claude Desktop:** if the Claude in Chrome toggle isn't active in the desktop app's Connector settings, restart or update Claude Desktop.